**Worked example: following "/format" from keystroke to answer**

The Claude Academy course "Claude with Amazon Bedrock" builds an example Model Context Protocol (MCP) client in Python. This walkthrough traces one MCP prompt through that client.

*On the server.* A prompt named "format" is defined with the `@mcp.prompt` decorator, which is how a Python MCP server declares a prompt. The function behind it is `format_document`, and its job is to rewrite a document in Markdown. The prompt expects a parameter called `doc_id`.

*In the client.* The user types a forward slash, and the available prompts appear as commands. One of them is "/format", described as rewriting the contents of the document in Markdown format. After selecting it, the user is asked to choose from the available documents.

*The request.* The client asks the server for the "format" prompt and provides the chosen document's ID as the `doc_id` argument. Arguments in such a request reach the server's prompt function as keyword arguments. The function uses them to customize the content, so the ID is interpolated into the prompt text.

*The exchange with Claude.* The example client feeds the completed prompt directly to Claude as a user message. At this point Claude has two things: the instructions and the document ID. In this flow, Claude uses the available tools to fetch the document's content, and then responds with the reformatted result.

The work is divided among three parties. The server supplies the prompt text, the user picks the document, and Claude retrieves the content through tools and produces the Markdown version.